`strip_orphaned_advisor_blocks(messages)` is Anthropic's example function, from its May 13, 2026 computer use guide, for cleaning a Claude API history once the advisor tool (beta) is disabled. It walks the messages and removes `server_tool_use` blocks with `name == "advisor"` and all `advisor_tool_result` blocks. It is meant to be called before any request that doesn't include the advisor tool.

```python
def strip_orphaned_advisor_blocks(messages):
    """Remove advisor server_tool_use / tool_result blocks from history.
    Call this before any request that doesn't include the advisor tool."""
    for msg in messages:
        content = msg.get("content")
        if not isinstance(content, list):
            continue
        msg["content"] = [
            block for block in content
            if not (
                isinstance(block, dict)
                and (
                    (block.get("type") == "server_tool_use"
                     and block.get("name") == "advisor")
                    or block.get("type") == "advisor_tool_result"
                )
            )
        ]
    return messages
```